In the Zoom plugin for Claude, the `zoom-oauth` skill sorts Zoom authorization into four use cases: Account Authorization, User Authorization, Device Authorization and Client Authorization. Each one is matched to a Zoom app type. Account Authorization is the use case that relies on the Server-to-Server app type. User, Device and Client Authorization all rely on the General app type.